**Aren't Claude Platform on AWS and Amazon Bedrock basically the same thing as far as Access Transparency goes?**

They are treated differently. Access Transparency, the record of human access to your content by Anthropic personnel, covers Claude Platform on AWS. Its events are generated within Anthropic's Compliance API, so look for `anthropic_access` activities on the Activity Feed there and not in AWS CloudTrail.

Amazon Bedrock is not covered. It is a partner-operated platform, and for Claude traffic on Bedrock you refer to that platform's own transparency controls. Confirm which of the two products a workload runs on before expecting events from it.